**Forward through Sonnet versions, reasoning comes along**

Does a chat that began on an older Sonnet model keep its reasoning on a newer one? Yes: going from Claude Sonnet 5 to Sonnet 5.5 or Sonnet 5.6, or from Sonnet 5.5 to Sonnet 5.6, the earlier thinking blocks remain readable. Going backward is different. A request to Sonnet 5.5 is answered without Sonnet 5.6's reasoning, and a request to Sonnet 5 is answered without the reasoning of 5.5 or 5.6. This compatibility is part of preserved thinking, and you should keep sending the whole conversation in either direction.